**Reading an organization's RBAC roles (Anthropic TypeScript SDK, beta)**

There are two ways to look at role-based access control (RBAC) roles from TypeScript. With a role ID in hand, a GET on /v1/organizations/rbac_roles/{rbac_role_id} fetches that role as a `BetaRBACRole`. Without one, a GET on /v1/organizations/rbac_roles lists roles as a `BetaRBACRolesPageCursor`. The Anthropic TypeScript SDK names the single lookup `retrieve` and the listing `list`, and places both on the beta resource `client.beta.organization.rbacRoles`.

```ts
const roles = await client.beta.organization.rbacRoles.list({ ...params });
const role = await client.beta.organization.rbacRoles.retrieve(rbacRoleID);
```